A developer reviewing how an agent talks to users during paid video generation needs a checklist of the moments when a button menu is the wrong format. The QuickDesign skill supplies one in `confirmation-rules.md`, found in the quickdesign plugin of the anthropics/claude-plugins-community repository. It names four cases where Claude should not call `AskUserQuestion`, the tool that shows a clickable picker:

1. Open-ended approval inviting custom feedback ("does this banana look right?", said of a Nano Banana image edit), which gets a normal prose pause because the feedback is more nuanced than 4 buttons.
2. Yes/no questions with no meaningful tradeoff, which Claude just asks.
3. Mid-flight progress updates ("Seg 2 done, moving to Seg 3"), which are status, not decisions.
4. The plan summary emitted before any paid generation, called Gate 1, which stays long structured prose so the user sees all parameters at once.